A cleanup script at a small edtech startup removes old Skills from the team's Claude API account. Its author, Devon, noticed that one identifier looked like `skill_01JAbcdefghijklmnopqrstuvw`, so he plans to add a regular expression that rejects anything with a different prefix or character count before sending the request.

That check is a risk. The Claude API's Delete Skill endpoint, `DELETE /v1/skills/{skill_id}`, has a single path parameter, `skill_id`. It is a string that uniquely identifies the skill, and the format and length of these IDs may change over time. A pattern built around today's shape could later reject valid identifiers and leave unwanted Skills in place. Devon should store each ID as a plain string without a fixed length and insert it unchanged into the path where `{skill_id}` appears.